**I set up a recurring Claude job inside a Slack thread, and now its results show up in the main channel. How do I get them back in the thread?**

Disable the routine, then set it up again from the thread where you want the results. To disable it, name the routine to Claude, as in "disable the Friday rollup".

In Claude Tag, a routine (a job that runs on a schedule) created from inside a thread usually reports back in that thread on each run. "Usually" is not a guarantee, so when you create the new one, explicitly ask Claude to report back in that thread. Should the posts start landing at the channel's top level again, repeat the disable and re-create steps.